**Finding agents that can launch workflows on their own**

Before leaving dynamic workflows enabled on self-hosted Claude Managed Agents 0.20.0, work out which agents could trigger a large bill unprompted. A single run may start as many as 1,000 agents, so put a limit on each run's spending. The agents able to begin a run that nobody requested are those with the `multiagent` type set to `multiagent_20261001`.